**Two suspects for a 400 after moving a Claude app to Amazon Bedrock**

When a ported request comes back with a 400, look first at the endpoint and then at the model. On `bedrock-runtime`, automatic prompt caching is the likely cause: remove the top-level `cache_control` and set explicit breakpoints. With an older deployment of Claude Sonnet 4.0 or 4.5, Opus 4.5 or 4.6, or Haiku 4.5, the cause may be fine-grained tool streaming, because these have rejected `eager_input_streaming` even though it is documented for every model. Both features otherwise count as generally available on Bedrock, Vertex AI, Microsoft Foundry, the Claude API and Claude Platform on AWS.